**Q: When is enabling EFS in place a dead end? I want the list of cases where a customer needs a fresh linked workspace.**

Two cases apply to a workspace that is already linked to a customer's user profile, and they surface at different moments.

The first you can know before you start. If the workspace is on Legacy zero data retention (Legacy ZDR), Enterprise Frontier Safeguards (EFS) can't be turned on for it. Create a new linked workspace for the customer and move their traffic to it.

The second shows up in a response. If the Admin API request that attaches the customer's bucket returns `baa_confirmation_required`, stop pursuing the in-place route and create a new linked workspace in the Claude Console instead.